A QA tester has been handed a new checkout for an online furniture store that takes payments through Mercado Pago. Before launch he has to run purchases from start to finish, and he needs pretend buyers and card numbers meant for testing rather than his own card.

In Claude Code, the Mercado Pago plugin has a skill devoted to that preparation: `mp-test-setup`. It covers three things, which are test users, credentials and test cards. Those line up with what the tester is missing: accounts to act out the purchases, the credentials involved, and cards intended for trial payments.

The skill is one of four that the plugin's single agent routes to. The others are `mp-integrate`, `mp-webhooks` and `mp-review`.